**Troubleshooting: a skills-only Plugin does not report `reach: "contained"`**

*Applies to:* the Plugins API for Claude Enterprise organizations. The API is not offered to Claude Platform (Claude Console) organizations or to those with HIPAA readiness enabled.

*Symptom:* A Plugin made of Markdown skills and commands, with no MCP server, CLI or hook, comes back from `POST /v1/organizations/plugins` with `reach` set to `privileged` or `null`. The `reach` field classifies how far the version served in claude.ai reaches.

*Check the frontmatter.* An `allowed-tools` entry in a skill, command or other Markdown file pre-approves tools and makes a non-`remote` version `privileged`. The entry has no such effect when it is empty or lists nothing beyond `AskUserQuestion`, `TodoWrite` and `ToolSearch`.

*Search the text for `!` commands.* Claude Code can run a shell command marked with `!` when it loads a skill's or command's text, so one such command is enough for `privileged`. Look also for text that an argument or plugin option could complete into a command. The search should cover more than the obvious files: any file named `SKILL.md` can count, and all Markdown files can count if the server cannot determine which ones Claude Code would load.

*Consider unreadable or oversized files.* When the frontmatter or text of a Markdown file that could change the value was unreadable or past a size limit, the version never gets `contained`. It gets `null` or `privileged`, or `remote` if something else it declares makes it so.

*Related symptom: identical files, different values.* The value is normally worked out at the moment a version is stored, under the rules then in force. An older version can show `null`; it can show `contained` where the same files stored today would be `privileged`, `remote` or `null`; or it can show `privileged` where today they would be `contained` or `remote`.